**`RateLimitError` across the Anthropic SDKs**

`RateLimitError` is the exception that the Anthropic Python, TypeScript and Ruby SDKs raise when the Claude API answers with HTTP 429. Java and PHP name the equivalent class `RateLimitException`, and C# names it `AnthropicRateLimitException`. A handler for this class typically backs off, meaning that it waits before sending the request again. One kind of 429 is different: a response caused by a monthly spend cap is not retryable.

```python
except anthropic.RateLimitError as e:         # 429 - back off and retry
    ...
```